**Q: I run paid acquisition for several apps across a few ad networks. My understanding is that the Seametric plugin lets Claude report what we spend on TikTok and Snapchat as well as Google and Meta, but can't adjust a budget. Is that right?**

Both parts match what the plugin's listing in the Claude marketplace says. Seametric Mobile Analytics covers ad spend on four platforms: Google Ads, Meta, TikTok and Snapchat. You can ask Claude about the money spent advertising your mobile apps and games on any of them. The listing also calls the plugin read-only and states that Seametric never changes campaigns or budgets. If an answer about TikTok spend persuades you to lower a budget or alter a campaign, that change has to be made outside Seametric.